**spiffe-helper on VMs and bare metal**

spiffe-helper fetches a JWT-SVID, the signed JWT form of a SPIFFE identity, from SPIRE Agent and keeps it refreshed in a file. On virtual machines and bare-metal hosts, it runs as a system service alongside the workload that calls the Claude API through Workload Identity Federation. Both the helper and the workload are pointed at a shared directory.